Split panes for Claude Code agent teams depend on terminal tooling, which is worth checking when teammates don't appear after split panes were explicitly requested. On macOS, Linux, or WSL, tmux must be installed and available in PATH:

```bash
which tmux
```

For iTerm2, the `it2` CLI must be installed and the Python API enabled in iTerm2 preferences. Teammates are the independent Claude Code instances a lead session coordinates, and agent teams are experimental and disabled by default.